A second-year law student named Tomás has just joined an immigration clinic. He knows there is a tool for tracking due dates but not which option does what.

The `/deadlines` skill in the legal-clinic plugin (Anthropic's claude-for-legal repository) routes by flag:

```
[--add | --report (default) | --update [id] | --complete [id] | --close [id] | --horizon=N]
```

With no flag it runs `--report`, a cross-case rollup showing overdue items and those due in the next 3, 7 and 14 days, broken down by owner and by practice area, with unassigned deadlines flagged. `--add` logs a new deadline. `--update [id]` changes fields and records a dated note. `--complete [id]` and `--close [id]` take an item off the active list in different ways, and `/deadlines --report --horizon=30` shows details beyond 14 days. The skill tells Claude to confirm any write before committing it.